A Claude Enterprise organization that already knows the ID of one of its RBAC (role-based access control) groups can look that group up directly through the Claude API. The lookup returns one group, the one whose ID was given. This operation is named Get RBAC Group and is listed with the beta organization endpoints. Organizations that are not on Claude Enterprise do not have it, since the whole RBAC Groups API is limited to Claude Enterprise.